A new project coordinator at an engineering firm finds that the company's Wrike workspace has its own kinds of work item, extra fields on those items and its own workflows. She does not yet know what they are called and asks whether they can be looked up from Claude.

The Wrike plugin for Claude has a search tool for each of the three. `search_customitemtypes` looks up custom item types, `search_item_customfields` looks up item custom fields, and `search_workflows` looks up workflows. The spelling differs between the first two names: `customitemtypes` is written as one unbroken word, whereas `item_customfields` has an underscore after `item`. All three appear among the 24 tools in the plugin's marketplace listing at claude.com/marketplace/plugins/wrike, alongside tools such as `create_task_item` and `update_items`.